**Three updates from the same job, and which `status` wins**

A long build reports twice that it is still going and then reports success, all before your next request to the Claude Messages API. Sending three blocks with the same `tool_use_id` isn't allowed, because a message takes one result per call. Concatenate the three texts with line breaks and label the block with the most recent output's `status`, which makes it final in this case. The result is a joined late result under async tools. It stays separate from the initial `status: "running"` answer, which must not absorb later output.